An analyst's run proved a solid theorem early, then aimed higher and has been stuck on the harder statement since. He worries that the first theorem will be abandoned as time runs out. The math-proof plugin's siege skill (`/math-proof:siege`) gives its judge sub-agent a way back. From round MIN_ROUNDS on, if the goal was raised in an earlier round and the raised statement has not yielded, the judge may conclude on the goal already proved. It does so by re-stating that goal in the claims ledger as the newest [GOAL] line, written "PROVED: [GOAL] …" and citing the earlier entry as "entry N" or "#N". In the final round, the judge is told to do this rather than let the rounds simply run out.